Continuations and context reminders both move into the user turn on Claude Haiku 5.5. Each used to be possible as an assistant prefill, a final assistant turn in `messages` that the model extends, but Claude Haiku 5.5 rejects prefill with a 400 error. A continuation in the Messages API now reads like this user message:

```text
Your previous response was interrupted and ended with `[previous_response]`. Continue from where you left off.
```

Here `[previous_response]` stands for the text on which the interrupted reply ended.